**Q: My list has plenty of rows with only a LinkedIn URL, and a few with just an email. I figured the Common Room prospect skill would search Prospector on those directly. Does it?**

It doesn't, because Common Room's Prospector can't be searched by email or LinkedIn URL alone. In List Mode, the skill's procedure for seller-supplied lists, Claude looks up a new person as a `ProspectorContact` by `fullName` and `companyDomain`, and only when the row has both values. Rows with just an email or LinkedIn URL are labeled "not looked up". A row that is searched but has no match isn't dropped either: Claude keeps it in the list and labels it.